The Lattice plugin for Claude lists 20 tools on its Claude marketplace page. Their names point to several areas of performance-management data: employees and departments, reviews, updates, feedback, goals, grow competencies and one-on-ones. Examples include `find-employees`, `submit-review`, `save-draft-update` and `find-one-on-ones`. Lattice MCP is the connection that brings this Lattice context into Claude.